**Two ways past a Mantle model error when no gateway is involved**

Say Claude Code reaches Amazon Bedrock with no gateway in between, and the Mantle endpoint answers with a `400` that names your model ID, meaning Mantle doesn't serve that model. To keep an ID in another format, such as the inference profile ID `us.anthropic.claude-sonnet-4-6`, send it to the Invoke API by running Mantle alongside that API. To keep the request on Mantle, replace the ID with a Mantle-format ID for a model that Mantle serves.